`default: "allow"`, the macOS-only mode of Anthropic Sandbox Runtime (srt) that restricts the network and allows most other things, changes the environment that commands see. They get a `TMPDIR` of their own under `/private/tmp`, where they may create Unix sockets and where `tmux` starts a server. `NODE_USE_ENV_PROXY=1` is also set so that Node's `fetch` uses the proxy. That needs Node 22.21 or later, or 24.5 or later. An older Node's `fetch` ignores the proxy and fails.